**Rules that must hold in every Claude Code conversation**

A constraint like "never modify the database schema" is only useful if Claude sees it every time it works on the project. The same goes for a team's coding style, its framework preferences, and any standard that applies across the whole project. In Claude Code, instructions of this always-on kind are written in CLAUDE.md, the file that is loaded into each conversation.